**Q: Our PHP logs show the same non-streaming fallback request going to Claude twice after a 400, but our Java service sends it once. Bug?**

**A:** Both are working as designed. The client-side refusal fallback middleware (beta) treats a failed non-streaming retry differently by language.

Java raises the error when a retry fails, and so do Python and TypeScript.

PHP and Go raise the error too, with one extra step. If the retry carried a fallback credit token and came back with a 400 error, they first send it once more without the token. That resend is the second request in your PHP logs. It requires both conditions, a 400 error and a token on the retry. Otherwise PHP and Go just raise the error.